A user's laptop or phone doesn't need to stay on for Anthropic's proactive-agent app, because the app comes with a virtual machine that has a browser of its own. Anthropic described this setup in the Claude changelog on October 21, 2026, when it announced the research preview of the app, which is called Claude Duet.